**A quick answer nobody asked Claude for**

Suppose a member asks a question whose answer is already in the channel's history or in Claude's memory, and a single message is enough to give it. Claude Tag, on its default **Respond automatically** option, may then answer in a thread below the question even without an @-mention. Such brief, self-initiated replies are posted under the plain name **Claude**.